After reading about proposed new hints for MCP tools, an open-source contributor named Ingrid searches GitHub for the place where the people discussing them keep their work. She finds several pull requests but cannot tell which repository belongs to the group itself.

The repository of the MCP Tool Annotations Interest Group is its experimental repo, `modelcontextprotocol/experimental-ext-tool-annotations`:

https://github.com/modelcontextprotocol/experimental-ext-tool-annotations

The group studies tool annotations in the Model Context Protocol, such as `readOnlyHint` and `idempotentHint`, along with proposals to extend them. Ingrid should know one limit before arriving with code: implementation work, such as building SDK features or reference implementations, may be explored in the experimental repo but is not the Interest Group's primary purpose. Proposals to change the specification, such as SEP-1862 on Tool Resolution, are pull requests in `modelcontextprotocol/modelcontextprotocol` and follow the SEP process.